**Three working arrangements between people and Claude**

Anthropic's Claude Resources page describes Claude at work in software engineering, in medical research, and in the working day of busy professionals. The relationship between Claude and the people involved is described differently in each setting.

The first arrangement is direction by engineers. Every request to the Claude Messages API passes through one service, and that service moved from the Python programming language to Rust. The rewrite was large in scale, and engineers Arvin Aminpour and Bharat Mediratta directed Claude through it. Their discussion of the project is titled "Migrating the Messages API from Python to Rust."

A second arrangement is scientific collaboration. At the Garvan Institute of Medical Research in Sydney, scientists are working with Claude toward two linked aims. They are trying to understand what causes disease, and they are trying to turn what they learn into new medicines. Both are stated as goals of work in progress, and the account appears under the title "How AI is being used in medical research."

In the third arrangement, Claude takes the initiative. Claude Duet is an app built for busy professionals, and Anthropic presents it as "Your Proactive Agent for Work." Proactive here has a specific meaning: Claude comes to the user first.

Set side by side, the engineers directed Claude, the Garvan scientists are working with Claude, and in Claude Duet it is Claude that approaches the user.